Priya, an analyst at a small research firm, copies numbers by hand from quarterly earnings PDFs because her text parser scrambles the tables. She wants one tidy report per filing, organized the same way every time.

The Claude Cookbook recipe "Using Haiku as a sub-agent" (published March 13, 2024) solves this with the Claude API in Python. A sub-agent is a separate model call that handles one piece of a larger job. Each PDF is converted to base64-encoded PNG page images and sent with an extraction prompt to Claude Haiku 5.5 (`claude-haiku-5-5`). In the recipe's run on Apple's fiscal 2023 statements, a sub-agent returned a Markdown report with numbered sections: Document Identification, Total Net Sales for the Quarter, Net Sales by Category, Net Sales by Reportable Segment, Key Contributors to Changes in Net Sales, and Supplementary Context. Claude Opus 5.5 then answers the overall question.